**Claude changelog entry of September 1, 2026: three betas for long conversations**

"Change effort and instructions partway through a long conversation" is the title of a Claude changelog entry that Anthropic dated September 1, 2026. Marked Beta and listed for API accounts, it announced three features: per-message effort, turn-scoped system messages, and progress notes from thinking. The first changes effort for later turns, the second limits a system message to the current turn, and the third returns short notes that Claude writes between tool calls. Each beta has its own header, and Anthropic described all three as giving long conversations more control.